**When my xdotool wrapper crashes inside a computer tool, how much of the error reaches Claude? Should I let it propagate?**

Catch it. For the computer toolset in the Claude Python and TypeScript SDKs (`BetaAbstractComputerToolset20260801`, beta), Claude reads a tool's error text, cut at 4,096 characters, and the SDK doesn't hide local paths in it. An error message that names a file on your machine reaches Claude with the path intact. Text that a tool returns is treated the same way: local paths stay in, and the cut is at 4,096 characters.

Catch exceptions inside each tool method, then raise `ToolError` in Python (throw it in TypeScript) with wording you wrote yourself, such as a short statement that the click failed.